**When I stitch Seedance clips together, what makes a cut look deliberate and cinematic?**

A real difference in the opening frame does it, according to the first-frame reference in the QuickDesign skill (anthropics/claude-plugins-community). When consecutive Seedance segments are concatenated and frame 1 of the next segment has meaningfully different framing, such as a move from medium to close-up, the cut reads as cinematography. The 4-15 seconds of micro-movement inside a segment is treated as decoration, and it does not define the cut. One condition applies: QuickDesign's default for documentary or casual UGC keeps the same framing in all segments, and framing changes happen only when the user explicitly asks.